To see what her agent is doing, the solo developer of a knitting-pattern generator has been scattering print statements through her Rust code. She would prefer a page to open in the browser for each run.

Each Claude Managed Agents session (beta) has a trace URL built from its ID. In the Anthropic Rust SDK, `client.beta().sessions().create(...)` returns the session, and `session.id` fills the last part of the address:

```rust
let session = client.beta().sessions().create(params).await?;
println!("Trace: https://platform.claude.com/workspaces/default/agents/sessions/{}", session.id);
```

Here `params` is the `SessionCreateParams` value for the run. One piece of the URL depends on her account setup. The `default` segment is correct only when the API key is in the Default workspace. If her key is in any other workspace, she replaces `default` with that workspace's ID.